**Q: I'm fairly new to the Claude Agent SDK in Python. Is there a way to change permissions from code, and what kinds of changes can I make?**

Yes, `PermissionUpdate` is the dataclass for updating permissions programmatically. Its one required field, `type`, names the operation, and it takes one of six values:

- `"addRules"`, `"replaceRules"` and `"removeRules"` for permission rules
- `"setMode"` for the permission mode
- `"addDirectories"` and `"removeDirectories"` for directories

```python
update = PermissionUpdate(type="setMode", mode="acceptEdits")
```

A `can_use_tool` permission callback can return these objects in the `updated_permissions` list of a `PermissionResultAllow`. Keep that list to 4,096 items or fewer, counting each update and each entry in its `rules` or `directories`. With more, Claude Code treats the result as invalid and denies the tool call.